**Decision guide: choosing an approach in /draft-response**

The /draft-response skill, from Anthropic's customer-support plugin in anthropics/knowledge-work-plugins, gives a different sequence of steps for each kind of customer situation. The questions below sort four of them.

**Is the customer asking how the product works?** Treat it as a product question. The direct answer comes first, followed by relevant documentation links and, if needed, an offer to connect the customer with the right resource. A writer who does not know the answer says so honestly, commits to finding out, and gives a timeline.

**Is something broken?** Use the approach for an issue or bug. The reply recognizes the effect on the customer's work and reports what is known about the problem and where it stands. It passes along a workaround if one is available, sets expectations about when resolution will come, and promises updates at regular intervals.

**Has the matter been escalated?** The reply acknowledges both the severity and the customer's frustration. It accepts ownership without deflection or excuses, presents a clear action plan with a timeline, and says who is accountable for resolving the problem. If the severity makes it appropriate, it also proposes a meeting or call.

**Is the message a feature sunset, a delay or a can't-fix?** That is bad news in the skill's terms. State it directly rather than burying it, and explain the reasoning honestly. The reply then acknowledges how this particular customer is affected, offers alternatives or mitigation, and provides a clear path forward.

The first three approaches each involve a timeline: one for finding an unknown answer, one for resolving a bug, and one for carrying out an escalation's action plan.